Scrolling line by line through a long TypeScript file is costing Marek his afternoon. He builds Claude Code mods and needs a faster way to find names in the mod type declarations, `claude-code.d.ts`. Each kind of name has its own search string:

| Looking for | Search for |
| :- | :- |
| An event | Its name in quotes, such as `'tool.call'` |
| A hook's `next` argument | `type Next<` |
| A mods API method | Namespace, colon, brace, such as `fs: {` for `$.fs.write` |
| A render site's props | Site name and colon, such as `AbovePrompt:` |
| An element's props | Element name plus `Props`, such as `ButtonProps` |

An event's entry names the type that holds the event's fields, so Marek searches for that type next. After a namespace match, its methods follow. If the browser's search misses a name on GitHub, he searches the raw file instead.